**Is `ANTHROPIC_ENVIRONMENT_KEY` how every self-hosted worker authenticates?**

*I'm templating deployments for Claude Managed Agents (beta) and assumed one secret slot for that key would cover all our targets, including a cloud platform.*

It won't cover them all, because authentication depends on how you access Managed Agents. `ANTHROPIC_ENVIRONMENT_KEY` is the environment service key, which authorizes polling an environment's work queue and returning results to sessions. When you go through a cloud platform, such as Claude Platform on AWS or Claude Models on Google Cloud (Anthropic managed), the worker presents that platform's credentials instead of the key.

Your template needs one more rule for those targets: run tool calls somewhere they can't reach the worker's cloud credentials. The cloud metadata server must be out of their reach as well.